# Decision Guide: Can Your Organization Use the Payhawk Plugin for Claude?

The questions below help a team judge whether the Payhawk plugin for Claude, which handles company spend in conversation, fits its situation.

**Do you have an active Payhawk account?** The plugin requires one. Without it, the plugin's stated requirement is not met.

**Will someone have to handle API keys?** No. Users connect with their Payhawk login by way of OAuth, an authorization method, so there are no keys to manage.

**Could a user do more through Claude than in Payhawk itself?** According to Payhawk's marketplace listing, write actions are capped at what the user could already do in the Payhawk app. The listing also states that the organization's approval workflows, spend policies and roles are respected by every action.

**Is there a check before something sensitive happens?** Payhawk says sensitive actions request confirmation before running.

**Where do analytical answers come from?** When a finance team asks about spend by team, about trends or about anomalies, the answer is produced server-side by Payhawk's insights engine.

**Is your company the kind Payhawk serves?** Its listing in the Claude marketplace names mid-market and enterprise companies across 33 countries as its customers. Payhawk is based in London and has offices across Europe and the US.

Of these points, the active account is the one the listing states as a requirement. The others describe how the plugin connects, how it is constrained, where analytical answers come from and whom Payhawk serves.